**A colleague shared a view-only doc with me in Claude Docs. What does the Tab key stop on in there?**

In a doc you can only view, Tab moves between these items:

- links in the text
- mentions of another doc or of a doc tab (one of the tabs inside a doc)
- any wide table, so that you can scroll it with the arrow keys
- video play buttons
- the buttons beside headings that collapse or expand a section, if the doc has them

Each heading button appears when focus reaches it. Press Return (Enter on Windows) or Space on one to collapse or expand its section.